Halfway through writing a one-off script, the maintainer of a birdwatching identification app realizes that she will run it exactly once. All it does is change a workspace on Claude Platform on AWS and archive an old test workspace.

No code is needed for that. The Admin API is one way to manage workspaces, and there are two others that support creating, updating and archiving:

- the AWS Console
- the Claude Console, for a user who holds the Admin role

The Admin role condition applies to the Claude Console route. Opening the Claude Console also requires the IAM action `aws-external-anthropic:AssumeConsole`. For a single change, either console does the job. The API route suits repeated work, for example a CI/CD role allowed `CreateWorkspace`, `UpdateWorkspace` and `ArchiveWorkspace` that provisions workspaces on every release.